Two vendors have sent a startup's general counsel their subscription agreements, and both summaries say liability is limited to twelve months of fees. He wants to know whether the offers are really equivalent.

They may not be. The saas-msa-review skill, in the commercial-legal plugin of Anthropic's claude-for-legal repository, tells Claude to check whether a SaaS liability cap applies to all liability or only to direct damages. The skill's reasoning is that a 12-month cap on direct damages with uncapped consequential damages is a completely different position from a 12-month aggregate cap, which covers everything together. Claude is instructed to state both treatments explicitly: how the agreement handles direct damages, and how it handles indirect or consequential damages. With both treatments written out for each vendor, the general counsel can see whether the shared twelve-month figure limits the same things. A lawyer still verifies the draft and decides.